# Before and after: renaming an internal toolkit for the Plugins API

Marta maintains a support toolkit and wants to publish it to her Claude Enterprise organization through the Plugins API. Most of her work turns out to be renaming.

| Item | Before | After |
| --- | --- | --- |
| Manifest location | `plugin.json` at the root, plus a copy | One file, `.claude-plugin/plugin.json` |
| Manifest `name` | `Équipe Support_v2` | `équipe-support-v2` |
| Manifest `description` | 640 characters | 480 characters |
| Skill names | Two skills called `triage` | `triage-email`, `triage-chat` |
| File path | `docs/Q&A.md` | `docs/Q and A.md` |
| File pair | `FAQ.md` and `faq.md` | `faq.md` only |

An upload holds exactly one manifest, which must declare `name`. The accented `é` survives because `name` accepts lowercase letters from any alphabet, along with digits and hyphens. The capital, the space and the underscore do not. `name` and `displayName` stop at 64 characters and `description` at 500.

One `triage` skill sat in `skills/` and the other in a path listed under `skills` in the manifest. The skill rules cover both places, so the shared name had to change. Marta also removed an `<example>` tag from a `SKILL.md` description, since the required frontmatter `name` and `description` cannot contain XML tags.

Her two `escalate` commands stayed. One sits in `commands/billing/`, so its name includes the subfolder. That would not hold if the manifest named that file or subfolder directly, and two commands (or two agents) cannot share a name.

The ampersand went because paths use only letters, digits, spaces and `_ . - / ( ) ,`. Paths must also be relative, without `..`, and within 472 characters and 12 levels, with file names of at most 255 characters. Files whose paths differ only in letter case cannot coexist.